**Bedrock user. Can I pick any recent Claude model and keep thinking across a compaction?**

No. Amazon Bedrock lists just four models for compaction with preserved thinking: Claude Fable 5.1, Claude Opus 5.5, Claude Sonnet 5.5 and Claude Haiku 5.5. With those, the feature is in beta on the Messages API and needs the `compact-2026-09-04` header. It lets the thinking blocks in turns that follow an API-written summary remain valid, provided the conditions for kept thinking hold.

Five models that the Claude API supports for this feature are missing from the Bedrock list: Claude Fable 5.2, Claude Mythos 5.2, Claude Mythos 5.1, Claude Opus 5.6 and Claude Sonnet 5.6.